**"Cannot GET /webhook" in a browser**

"Cannot GET /webhook" is the message a browser shows when pointed at a Zoom Team Chat webhook endpoint, and it is normal. The Team Chat troubleshooting guide of the Zoom plugin for Claude (anthropics/knowledge-work-plugins) explains that webhooks are POST-only while browsers send GET requests. The proper test is a curl POST with a JSON body:

```bash
WEBHOOK_BASE_URL="http://YOUR_DEV_HOST:4000"

# Use POST instead
curl -X POST "$WEBHOOK_BASE_URL/webhook" \
  -H "Content-Type: application/json" \
  -d '{"event":"test"}'
```